**A late developer message that applies from the start**

Placing a developer message after the fifth user turn does not keep it there when OpenAI SDK code talks to Claude. The OpenAI SDK compatibility layer lifts it out, joins it with all other system and developer messages, and supplies the result as the Claude API's top-level `system` field. This behavior is called hoisting. To introduce instructions at a later point in the exchange, the feature to use is mid-conversation system messages, offered by the native Claude API.